**`tool_reference` blocks as the content of a `tool_result`**

A `tool_reference` block names a discovered tool, for example `{"type": "tool_reference", "tool_name": "get_stock_price"}`. In the client-side pattern of the Claude Cookbook recipe "Tool search with embeddings" (November 24, 2025), the Python application answers Claude's `tool_search` call by placing a list of these blocks in the `content` field of a `tool_result`:

```python
{
    "type": "tool_result",
    "tool_use_id": block.id,
    "content": tool_references,
}
```

`block` is the `tool_use` block in which Claude called `tool_search`. The recipe's requests send the beta header `anthropic-beta: advanced-tool-use-2025-11-20`.